`experimental-claude-tag-2026-10-21` is the beta header for managing Bundle repositories through the Claude Tag API. A Claude Tag Bundle can give Claude access to GitHub repositories wherever it is attached in Slack, and this feature reads and replaces those repositories. Its status is beta, and only Claude Enterprise organizations can use the Claude Tag API.